**Planning a home screen widget around blocked services**

A person who wants city-specific content on a Claude-made widget must name the city, because location is off limits. Google Sheets is usable while Claude Docs is not. Sites requiring a key, Claude Data, Zapier, Square, Amazon Selling Partner, and the connector for starting Claude Code sessions are excluded too. So are most apps for finance, health, or fitness, though such data may still arrive by email, a website, text typed or shared, or a self-added connector. These limits govern custom widgets in Claude for Android, which Pro, Max, and Ultra plans offer in beta.